"Do I paste the GitHub address a second time in the tool list?" asks a developer writing an onboarding bot for new hires at a software consultancy. The server is already described once on the agent, and repeating it seems wrong.

The PHP pattern for Claude Managed Agents (beta) links the two places by name. An MCP server, an external provider of tools, is declared in `mcpServers:` with a `name`. The `tools:` array then contains an MCP toolset entry whose `mcpServerName` refers to that name:

```php
use Anthropic\Beta\Agents\BetaManagedAgentsMCPToolsetParams;
use Anthropic\Beta\Agents\BetaManagedAgentsURLMCPServerParams;

$agent = $client->beta->agents->create(
    name: 'Onboarding Bot',
    model: 'claude-opus-5-6',
    mcpServers: [
        BetaManagedAgentsURLMCPServerParams::with(
            name: 'github',
            url: 'https://api.githubcopilot.com/mcp/',
        ),
    ],
    tools: [
        BetaManagedAgentsMCPToolsetParams::with(mcpServerName: 'github'),
    ],
);
```

The URL appears once, and `'github'` appears twice: as `name` and as `mcpServerName`. On PHP SDK versions before 1.0.0, most `::with()` calls also need `type:`.